Monitor's WebSocket watch in Claude Code was changed in version 2.1.319 to follow a permission rule that covers every Bash command. If that rule is a deny rule, the watch is refused. If it is an ask rule, meaning one that prompts the user, the prompt appears even when Monitor has an allow rule, or when the session is in bypass mode or auto mode. Those three no longer skip it.